**Q: I saw June 9, 2027 listed for Claude Mythos 5. Is that the day it gets switched off?**

That date is a floor, not a scheduled shutdown. The commitment for Claude Mythos 5 reads "not sooner than June 9, 2027", which means retirement won't happen before that day, and it doesn't say that retirement happens on it. The date falls exactly one year after the model's release on June 9, 2026. For now the lifecycle status of `claude-mythos-5` is "Active (verification required)": it is in service, for organizations verified through Anthropic's verification programs. Anthropic's model deprecations page tracks lifecycle status and retirement commitments for every Claude model, and Claude Mythos 5.2 is the current Mythos model if you want to plan a move.